After receiving a 3–5 ELA reading comprehension lesson, a teacher might be asked: "Would you like to (1) add more scaffolds for English learners, (2) differentiate by proficiency level, or (3) adapt to be specific to your state standards?" The question illustrates a rule that next steps be concrete, high-leverage and fitted to the subject and topic, with 3–4 of them offered. A generic "let me know if you want changes" counts as a non-offer. The rule belongs to Step 5c of Anthropic's `k12-lesson-plan-creation` skill.